A podcast engineer writing a Windows tool for remote interviews wants to draw a separate waveform for each guest, so she needs sound data that says whose voice it is.

In the Zoom Video SDK for Windows, the C++ event interface `IZoomVideoSDKDelegate` has three raw audio callbacks: mixed, one-way and shared. Each delivers an `AudioRawData*`, whose `GetBuffer()` returns a 16-bit PCM buffer. According to the Windows API reference in the Zoom plugin of Anthropic's knowledge-work-plugins repository, only `onOneWayAudioRawDataReceived` also passes an `IZoomVideoSDKUser*`. That makes it the callback for her per-guest waveforms, since `onMixedAudioRawDataReceived` and `onSharedAudioRawDataReceived` carry the audio data with no user attached.

```cpp
virtual void onMixedAudioRawDataReceived(AudioRawData* data_) = 0;
virtual void onOneWayAudioRawDataReceived(AudioRawData* data_,
                                         IZoomVideoSDKUser* pUser) = 0;
virtual void onSharedAudioRawDataReceived(AudioRawData* data_) = 0;
```